**From cost priority to image resolution**

How much cost matters decides which image size to try first for an agent that operates a user interface. A particularly cost-sensitive workload points toward 720p or 1366×768, since these are cheaper and retain strong performance. A workload that wants performance and cost weighed evenly points toward 1080p, the setting that struck a good balance in Anthropic's internal tests. These recommendations concern computer use on Claude Sonnet 5, and your own testing should confirm the final choice.